To react when a screen share changes state in the Zoom Video SDK for Windows, an app subclasses `IZoomVideoSDKDelegate` and overrides a callback with three parameters: `IZoomVideoSDKShareHelper* pShareHelper`, `IZoomVideoSDKUser* pUser` and `IZoomVideoSDKShareAction* pShareAction`. In the Zoom plugin guide's sample, a null check comes first, followed by two reads from the share action:

```cpp
if (!pShareAction) return;

ZoomVideoSDKShareStatus status = pShareAction->getShareStatus();
ZoomVideoSDKShareType type = pShareAction->getShareType();
```

The callback holding these lines is named `onUserShareStatusChanged`.